The "ERP scope: cost fields" item in the Claude for Manufacturing config profile is consumed by `quote-build`, `supplier-quote-request` and `daily-production-report`. When it is not configured, these skills read standard cost first, then average cost, then last purchase price, and name the field each figure came from. They never treat a field equal to the sell price as a cost. This is the missing-item behaviour recorded in the plugin's degradation map, the table of what each skill does when a setting is absent.